**Q: I believe the header on the claude-for-legal IP clause memo has to come off before anything goes to the other side. True?**

True. The `/ip-clause-review` skill in the ip-legal plugin of Anthropic's claude-for-legal repository says to strip the work-product header before any external delivery. The memo and the underlying agreement may be privileged, confidential or both, and the skill treats the memo as inheriting that status. It says to distribute the memo only within the privilege circle, and to mark and store it where privileged materials live. Claude prepends the header from the `## Outputs` section of `~/.claude/plugins/config/claude-for-legal/ip-legal/CLAUDE.md`, and the header differs by user role.